"Migrate from the Claude Enterprise usage and cost reports" is the guide for moving an integration off four endpoints of the Claude Enterprise Analytics API: `usage_report`, `cost_report`, `user_usage_report` and `user_cost_report`. Anthropic designated these endpoints legacy on October 29, 2026, the day the Usage and Cost Analytics API launched in beta, and all four remained supported. Integrations built on the Usage and Cost API, which turned legacy at the same time, had a separate guide, "Migrate from the Usage and Cost API".